Every MCP server behind an MCP tunnel in Claude Enterprise has to authenticate its callers, because the TLS session between Anthropic and the organization's proxy doesn't establish that Anthropic sent a given request. Despite Anthropic's restriction on tunnel access, an intermediate system on that hop can deliver its own requests to the proxy, a threat known as injected requests. A system in the same position can also drop traffic, which the TLS session doesn't prevent.